`evaluation/csvs/evaluation_results_detailed_level_three.csv` holds the per-question Level 3 results of the Claude Cookbook's retrieval augmented generation (RAG) guide (July 2024). The guide's Python code builds a pandas DataFrame with five columns: the question text, its retrieval precision, recall and MRR (Mean Reciprocal Rank), and its end-to-end result. It writes the table without an index column.

```python
df = pd.DataFrame(
    {
        "question": [item["question"] for item in eval_data],
        "retrieval_precision": precisions,
        "retrieval_recall": recalls,
        "retrieval_mrr": mrrs,
        "e2e_correct": e2e_results,
    }
)
df.to_csv("evaluation/csvs/evaluation_results_detailed_level_three.csv", index=False)
```